The CourtListener plugin for Claude is built and operated by Free Law Project. Its Claude marketplace listing identifies that organization as a 501(c)(3) nonprofit "dedicated to making the law broadly accessible." Free Law Project is also the organization behind the CourtListener legal research platform, so the plugin and the platform that it connects Claude to come from the same nonprofit.